**I enabled Chrome by default in Claude Code, so I figured sessions I open from my phone would have it too. They don't. Bug?**

It's expected behavior for the `claude remote-control` server. With no Chrome flag, the session the server pre-creates and any session you start from claude.ai/code or the Claude app begin with Chrome integration off, even when Chrome is enabled by default. To let Claude use Chrome on your machine while you work from another device, turn it on explicitly:

```bash
claude remote-control --chrome
```

`--no-chrome` turns it off in the sessions the server creates. Both flags require Claude Code v2.1.273 or later. One exception exists when you pass neither: a session the server starts for one of your project threads follows the Chrome-by-default setting, except in `bypassPermissions` mode.